**Moving what another assistant knows about you into Claude**

Getting another AI service's knowledge of you into Claude begins in that other service: a prompt asks it to write out its memory. With that text copied, you start an import in Claude on the web or Claude Desktop, paste the text into the box provided, and submit it with the "Add to memory" button. That export, open and paste sequence is the experimental memory import flow as it works on Claude's legacy memory experience, the older version of memory from chats. Enterprise plans using legacy memory can't currently use it.